Someone who uses Claude on an Android device and wants the Pro plan can subscribe within the app they already have open. The payment is handled as an in-app purchase, finished by following the payment instructions at the end of the sign-up. The app that offers this is Claude for Android, and the plan being bought is Claude Pro.